Mei operates the login service behind several HTTP-based MCP servers. In her logs she sees an app identify itself with a full web address where she expected a short ID string, and she suspects a bug.

It is a client using Client ID Metadata Documents, one of three registration mechanisms in MCP authorization (specification version 2026-07-28). Such a client uses an HTTPS URL as its `client_id`. The authorization server detects that the `client_id` is URL-formatted, fetches the metadata from that URL, and receives a JSON metadata document. It then validates the metadata and the `redirect_uris`. Authorization servers and MCP clients SHOULD support this mechanism, so Mei's service should handle these IDs by fetching and validating the document. The alternatives are pre-registration and Dynamic Client Registration, which is deprecated.